Before a quarterly meeting, a general counsel asks a simple question: of everything the team has flagged after recent rule changes, what is still unresolved, who is responsible, and when is it due? Her team uses the regulatory-legal plugin from Anthropic's claude-for-legal repository, which includes an open gaps tracker. The command is:

```
/regulatory-legal:gaps
```

The plugin flags gaps when it compares new regulations against the company's policy library. The tracker shows what is flagged and not yet closed across the portfolio, with an owner and a deadline. Because the setup interview asks who owns which policy so that gaps can be routed to the right person, the general counsel can read the list and see whom to ask about each open item.